**Managed Agents, TypeScript: how do I create a cloud environment?**

With a client from `@anthropic-ai/sdk`, call `client.beta.environments.create` and pass a `name` and a `config`:

```typescript
const environment = await client.beta.environments.create({
  name: "my-dev-env",
  config: {
    type: "cloud",
    networking: { type: "limited", allow_package_managers: true, allow_mcp_servers: true },
  },
});
console.log(environment.id); // env_...
```

Setting `config.type` to `"cloud"` makes it a cloud environment. This example uses `"limited"` networking and sets both `allow_package_managers` and `allow_mcp_servers` to true. The returned object carries an `id` that begins with `env_`. Keep that value, since you pass it as `environment_id` when starting a Claude Managed Agents session with `client.beta.sessions.create`.